**Storing per-project configuration for a Claude Code plugin**

A Claude Code plugin sometimes needs configurable behavior, per-project state, or a place for user preferences. Anthropic's plugin-dev toolkit answers these needs with one convention: keep the configuration in a markdown file that opens with YAML frontmatter and continues with a markdown body, at the path `.claude/plugin-name.local.md`. The part of the toolkit that teaches this convention is the skill called plugin-settings.